An engineer at a fleet-maintenance startup notices that every notification from Anthropic stopped on the same day a colleague disabled an encryption key. Nothing arrived about the key itself either.

Organization webhooks (beta, Claude API) have a failure case that explains this. The customer-managed encryption key of the organization's default workspace might encrypt a webhook endpoint's name, description, or signing secret. If that key fails while it encrypts any of them, the endpoint might miss every event until the key works again. The gap includes the `external_key.failed` event for that very key.

The startup needs a signal that doesn't pass through the endpoint. It alerts on the Messages API errors `cmek_key_disabled`, `cmek_key_network_blocked` and `cmek_key_unreachable`, and it catches up on missed events at a regular interval.